**Questions from a developer new to Claude Managed Agents**

*Can I try out an agent through a visual interface?*
Yes. The Console agent builder in the Claude Console lets you create agents, configure them and test them visually.

*What exactly does a session run?*
It runs an agent configuration, which specifies the model, system prompt, tools, MCP servers and skills. Configurations are versioned and can be reused.

*Who writes a dynamic workflow, me or the agent?*
The agent does. A dynamic workflow is a program that an agent writes in order to run many agents in the background and merge what they return. It belongs to multiagent orchestration, the feature through which a session's agent hands work to other agents and consults an advisor model.

*Is a dream the same thing as a memory store?*
No. A memory store is a collection of text documents that an agent reads and writes, which is how information survives beyond a single session. A dream is a job. It reads a memory store along with past session transcripts, then writes a new store in reorganized form.

*What does the session viewer offer that the agent builder doesn't?*
Both are in the Claude Console, but they serve different moments. The builder is for setting up and testing an agent. The session viewer, with its per-session usage totals, is for seeing the actions an agent took and the usage it incurred.

*Do I have to host anything to give the agent a place to run code?*
Cloud sandboxes provide that place on Anthropic-managed infrastructure, as isolated Linux containers for a session's tools and code.